**Is there a setting that strips document text from Inference hooks prompt frames but keeps prompt checks running?**

The control that stops that text also ends prompt checks. In Inference hooks (Claude Enterprise), a prompt frame sent to your AI security server can hold text extracted from a file you allowed, even with **Send file content** off. Turning off **Check prompts and tool calls**, which is on by default, stops it. Your server then also gets no members' prompts, no tool calls and no text that an app puts in a message, so it checks none of those. File checks (beta) run from their own **Check files** switch. Organizations on a HIPAA-ready Enterprise plan, and a few other organization types, can't turn **Check prompts and tool calls** off or use the file settings.